`paused_reason` with `type: "error"` appears on a Claude Managed Agents deployment (beta API) when a scheduled fire recorded a failed run whose error auto-pauses the deployment. A deployment is a configured agent instance that can run on a cron schedule. The nested `error.type` identifies the failure, and five values concern archived dependencies:

- `agent_archived_error`: the deployment's agent was archived.
- `environment_archived_error`: its environment was archived.
- `workspace_archived_error`: its workspace was archived.
- `memory_store_archived_error`: a referenced memory store is archived.
- `vault_archived_error`: a referenced vault is archived.